Before sending each request, a museum audio-guide backend on Claude Opus 5.5 runs a tidy-up function over the whole history. It trims the ends of text, drops blank blocks, sorts JSON keys and collapses double spaces. The developer wants to know whether any of this endangers Claude's earlier reasoning.

With preserved thinking on Claude Opus 5.5, the API compares the resent conversation with the record in each `thinking` block's `signature`. That check, and the `prefix_diff.py` migration script that mirrors it, ignores:

- `cache_control` markers
- string content versus a single text block
- leading and trailing whitespace of a text block
- whitespace-only text blocks
- key order

Three of the four steps are therefore harmless. Collapsing double spaces is the exception, because interior whitespace counts as a change: `"Room  4"` becoming `"Room 4"` in a turn already sent is an edit. That step must not touch sent history.